**Q: What assumptions does the customer actually see on a quote from quote-build?**

Under the quote-build skill in Anthropic's Claude for Manufacturing plugin, "the customer quote states what was quoted, not how it was estimated." Its assumptions name three things: the drawing revision priced to, the tolerances as read, and any capability flag, such as a tolerance tighter than the plant has demonstrated on that process, worded as a statement of scope. The skill gives this example:

*"priced to PN-4471-B Rev 2; unspecified tolerances ±0.005 in per the drawing's general note"*

How the prices were arrived at belongs on the separate internal cost sheet that the estimator keeps.